Each quarter, a franchise operator wants software to produce a budget workbook with linked sheets for every store, plus a slide deck for the owners' meeting. The first outputs from Claude Opus 5 are solid, but they ignore the company's colors and its usual slide order, which the developer never mentioned.

The model fits the job. Claude Opus 5 generates and works with complex, multisheet spreadsheets containing non-trivial formulas, and it produces well-structured slide decks. Any specific styles or templates it needs to follow should be given in the prompt. The developer therefore spells out the house format: the sheet names, the number formatting, the color scheme, and the sequence of slides that owners expect. Claude Opus 5 then has the template to follow when it builds both files.